A genealogy site sells fixed-price family-history searches carried out by an agent. Some searches wander for a long time and cost more than the customer paid. The developer has been tallying usage in a side process and killing jobs that look expensive.

Claude Managed Agents (beta) offers session budgets, a hard dollar cap on what one session can spend. The developer sets `budget` when creating the session. The amount is expressed in cents, so "500" means $5.

When the cap is hit, the session pauses with `budget_reached`. Because it is paused, the search can continue later: changing or removing the budget lets it resume. The site could ask the customer whether to pay for a deeper search and raise the budget on a yes. Agents that run on a cron schedule through scheduled deployments have their own deployment budgets.